Two decisions arise when Claude uses someone's own tools in a shared Slack channel: how far Claude reaches, and how much the other members see. Anthropic leaves both with the tool's owner, matching the way connectors behave in direct messages, and the owner is free to disconnect a connector whenever they choose. These controls apply to the personal connectors that Claude Tag (beta) supports in channels.